**What a narrower `allowed_inference_geos` does to a pinned agent**

`allowed_inference_geos`, the workspace's list of permitted inference geographies, applies to Claude Managed Agents pins that were saved before the list changed. Once the list no longer includes an agent's `inference_geo` value, two things follow. Creating a new session from that agent is no longer possible, and sessions that were already running refuse further turns. Pins are never grandfathered, because workspaces rely on them for compliance.